**The `project` field for `gcp_secret_manager`**

`project`, in a `secret_store` block with `type: gcp_secret_manager`, names the Google Cloud project whose Secret Manager keeps vault credential secrets for a self-hosted Claude Managed Agents server. It takes the project ID, and the project number is the wrong value. The block also sets `prefix`, the name prefix reserved for the server's secrets.

```yaml
secret_store:
  type: gcp_secret_manager
  project: my-project        # the project ID, not its number
  prefix: cma-server-prod--
```